**My laptop has no Node.js on it, and I'd rather not set up a toolchain just for one plugin. Am I right that Hostinger Connector works in Claude Code without any of that?**

Yes, that's right. The Hostinger Connector plugin connects Claude to Hostinger's remote MCP server, so there is nothing to install on your machine. You don't need Node.js, you don't need npm, and you don't run a local server. What you do need is a way to authenticate with Hostinger. On first use you can sign in through your browser with OAuth, or you can set a `HOSTINGER_API_TOKEN` obtained from hPanel. After that, you ask Claude for what you want in plain language.